The first turn of an agentic task on the Claude API is sent once for every turn the task lasts. In a 40-turn task it goes out 40 times, because each request includes the whole history accumulated so far. Prompt caching reduces what this repetition costs. The turn is still transmitted each time, but once it is cached it is billed at the model's cache-read rate, a small fraction of the base input price that differs from model to model.